**`description` deserves the first round of edits**

`description` is the plain text part of a Claude API tool definition, and extremely detailed descriptions are by far the most important factor in tool performance. The more context it gives, the better Claude determines when and how to use the tool. A reasonable target is at least 3–4 sentences for each tool. That figure is a floor: a complex tool calls for a longer text.